**Forcing the full or the shorter system prompt in Claude Code**

Claude Code has two system prompts, a full one and a shorter one whose tool descriptions are abbreviated. Switching between them removes no capability: both keep every tool, hooks, MCP servers, and CLAUDE.md discovery. To pin the full prompt on any model, overriding even an experiment or server configuration that favors the shorter one, set `CLAUDE_CODE_SIMPLE_SYSTEM_PROMPT` to `0`, `false`, `no`, or `off`. Giving it `1` pins the shorter prompt instead.

```bash
export CLAUDE_CODE_SIMPLE_SYSTEM_PROMPT="off"
claude
```